**Q: I added a method to a generated file in the Anthropic TypeScript SDK. I'm guessing I shouldn't leave a comment flagging it as hand-written?**

Your guess is right. The CLAUDE.md in anthropics/anthropic-sdk-typescript tells contributors not to add a comment that marks code as hand-written, and the same goes for a comment that marks code as generated. If you come across one in a block you are already editing, remove it.

The guide establishes ownership through git instead. Commits from the generator carry a `Stainless-Generated-From: <sha>` trailer, and in a diff against that SHA, lines that appear only on your side are hand-written.